**Q: I added `autoConnectIde` to my Claude Code `settings.json` and nothing changed. Did I mistype something?**

The name is right, but the file is wrong. `autoConnectIde` belongs to a small group called global config keys, which Claude Code keeps in `~/.claude.json` instead of a settings file. Claude Code ignores these keys anywhere else, `settings.json` included. Note that `~/.claude.json` is a different file from `~/.claude/settings.json`. Move the key into `~/.claude.json`:

```json
{
  "autoConnectIde": true
}
```

You often don't need to open the file, because Claude Code and the `/config` command write most global config keys for you. Editing them by hand is also supported.